**Connecting GitHub for Claude Code cloud sessions**

Claude Code cloud sessions can be linked to your GitHub account from inside a Claude Code session. The credentials for that link come from the `gh` CLI on your local machine. To make the connection, type `/web-setup` at the Claude Code prompt, and the command uses those local `gh` credentials to connect the account for cloud sessions.